Connecting artificial intelligence straight to a bank's core banking is the stated purpose of one plugin on the Claude marketplace. Its description is in Portuguese but keeps the English term, saying the AI is integrated "diretamente ao core banking," meaning directly with the core banking. The company making this claim on claude.com is PicPay, and the core banking in question is its own, reached through the PicPay plugin.